**Mid-conversation system messages for session modes**

A mid-conversation system message, appended to `messages` with `role: "system"` in the Claude Messages API, can implement a session-level mode that grants standing consent to an expensive capability. Automatically launching multiagent workflows is one such capability. The pattern has three parts: the message that grants the permission, a short refresher every several turns, and an exit notice when the mode is turned off. It requires a model that supports the feature, such as Claude Opus 5.6.